**Making small on-screen details legible with the Claude computer toolset**

When fine detail on the screen has to be readable, the Claude Messages API's computer toolset can capture a rectangle and enlarge it: the crop is scaled up until it fills the image budget. The member tool that does this is `zoom`. Its arguments are described by `ComputerZoomInput`, and they travel in a `tool_use` block identified by these two fields:

```json
{
  "name": "zoom",
  "toolset_name": "computer"
}
```